Context7, Upstash's documentation lookup plugin in the Claude marketplace, lets a user narrow what it retrieves in two ways. Mentioning a version in the prompt targets that specific version of a library. An exact library can also be named, with phrasing such as:

```
use library /supabase/supabase for API and docs
```